**Troubleshooting the MCP Registry**

These entries cover the MCP Registry, the Model Context Protocol service at `https://registry.modelcontextprotocol.io`.

**Symptom: publishing fails after custom metadata was added.**
*Check:* measure the JSON under `_meta.io.modelcontextprotocol.registry/publisher-provided`. This is the place where the registry preserves a publisher's own metadata about its publishing process, and it is capped at 4096 bytes of JSON (4KB). Going over the cap causes the publish to fail.
*Fix:* shorten the custom metadata until it fits, then publish again.

**Symptom: a server was marked `deleted` by mistake.**
*Check:* the `deleted` status, set with the `mcp-publisher status` command, hides a server from discovery.
*Fix:* the change is reversible. Set the server's status back to `active` to restore it.

**Symptom: a listing looks like spam or appears malicious.**
*Fix:* act in two places. Report the server as abuse to the package registry underneath it, such as NPM, PyPI or DockerHub. Also raise a GitHub issue on the registry repo, starting the title with `Abuse report: `.

**Symptom: registry data has disappeared, or an integration that used to work has broken.**
*Check:* the MCP Registry has not reached general availability. While it is in preview, data resets or breaking changes may occur, and either could explain the symptom.
*Fix:* report the issue at https://github.com/modelcontextprotocol/registry/issues.